An upgrade from Sonnet 4.6 to Sonnet 5, or from Opus 4.6 to Opus 4.7, crosses a line for Claude API code that gives extended thinking a token budget. On the two 4.6 models the budget is only deprecated, with adaptive thinking (`{"type": "adaptive"}`) preferred. On Sonnet 5+ and Opus 4.7+ the same request is rejected with a 400, as it is on Claude Haiku 5.5 and Fable / Mythos 5/5.1/5.2. The field to delete from the `thinking` object is `budget_tokens`.